**A colleague told me only the 5-series models think mid-loop on the Claude API. True?**

Your colleague's list is too short. On the Claude API, interleaved thinking (reasoning between tool calls) is available in both the Messages API and Managed Agents on these models:

- **Claude Opus:** 5.6, 5.5, 5, 4.8, 4.7, 4.6
- **Claude Sonnet:** 5.6, 5.5, 5, 4.6
- **Claude Haiku:** 5.5
- **Claude Fable:** 5.2, 5.1, 5
- **Claude Mythos:** 5.2, 5.1, 5, and Claude Mythos Preview

Claude Opus 4.5 and Claude Haiku 4.5 are a separate case. They have the feature only in beta, only on the Messages API, and only with extended thinking, which is deprecated.